Nadia runs the tooling for a small game studio and has collected the team's Claude Code plugins into one catalog. She named it "Studio Tools" and wants to know whether the file is sound before she shares it.

The check is `claude plugin validate <path>`, pointed at the marketplace root or at `marketplace.json`, the file that defines a plugin marketplace. It reports problems at two levels, Error and Warning.

```bash
claude plugin validate ./studio-marketplace
```

Her name fails with an Error because it contains a space, and the message suggests kebab-case such as "my-marketplace". Changing `name` to `studio-tools` fixes it. The same field also gets an Error when it is empty (`Marketplace must have a name`), when it contains a path separator (`/` or `\`) or a `..` sequence, or when it is just `.`.